The build breaks the moment a developer on a bike-rental platform adds Anthropic's package for Claude Platform on AWS to a Go file. That file already imports `github.com/aws/aws-sdk-go-v2/aws`, and the new import path also ends in `aws`, so the two names collide.

An import alias resolves it. The Anthropic Go SDK's package for Claude Platform on AWS, which is available in beta, is imported under the name `anthropicaws`:

```go
import (
	anthropicaws "github.com/anthropics/anthropic-sdk-go/v2/aws"
	"github.com/aws/aws-sdk-go-v2/aws"
)
```

With both packages imported this way, `aws` keeps referring to the AWS library, so the existing code in the file needs no renaming. Anthropic's identifiers are written with the alias: the client is constructed with `anthropicaws.NewClient(ctx, cfg)`, and `cfg` is an `anthropicaws.ClientConfig` value.